After a scheduled run, a business owner first sees how many inquiries arrived, the median time to draft a reply and how long the oldest draft has waited. Four groups follow in order: 🔥 leads needing the owner now, each with an action and where and when the page went out; ✎ drafts awaiting approval; ⚑ messages held with no draft, with a channel on file for verification; and ✓ replies approved and sent since the last digest. Anything unavailable that run comes last. This layout is the digest of the speed-to-lead skill in Anthropic's Small Business plugin.